Priya manages the logistics team's channel and wants Claude to reach the company's AWS role so it can look up shipment data. When she tries to set it up, Claude Tag answers: "This needs full Claude Tag management permission. Ask an organization owner."

What she needs is a federated connection, meaning a gateway, AWS role, Google Cloud identity, or authorization server connected to Claude Tag. These are managed on the **Federated agent access** page, under **Claude Tag** in the admin settings sidebar. Changing them requires an organization Owner or an admin with full Claude Tag management permission. Channel managers, and admins whose Claude Tag permission covers specific channels only, can't connect a gateway, cloud role, or authorization server. Priya should ask an Owner or a fully permitted admin to make the connection from their own account.